**Practice problems with answers: tokens and thinking blocks on Claude Haiku 5.5**

Two terms appear below. A *tokenizer* splits text into the tokens that a model counts. A *thinking block* is a response content block of type `thinking`.

**Problem 1.** A classification prompt measured 3,000 input tokens on Claude Haiku 4.5. What size should be expected on Claude Haiku 5.5?

*Answer.* Around 3,900. Claude Haiku 5.5 has the same newer tokenizer as Claude 4.7 and later models, which yields approximately 30 percent more tokens for identical text.

**Problem 2.** Can 3,900 be recorded as that prompt's size?

*Answer.* No. The percentage is approximate and shifts with the content, so the prompt should be recounted on Claude Haiku 5.5 and the measured figure recorded.

**Problem 3.** Account A produced a Claude Haiku 5.5 thinking block. Account B is linked to A, and account C is not. Where does the block work?

*Answer.* In A and in B. It does not work in C.

**Problem 4.** A database holds Claude Haiku 5.5 conversations from two unlinked accounts, A and C. A script replays all of them through C. What should change?

*Answer.* The script should send each conversation through the account it came from: those from A through A, those from C through C. The thinking blocks from A are usable only in A or in an account linked to A.

**Problem 5.** A routing service saves its Claude Haiku 5.5 conversations and resumes them, always through the single account that created them. Does the account restriction call for any work?

*Answer.* None. The restriction is relevant only when stored conversations are replayed through a different account, and this service never does that.